`blockReadsOutsideWorkingDirectories` is a Claude Desktop configuration key (1.46388.1 or later, effective with Claude Code v2.1.257 or later) that limits reads outside a Code session's working directories, meaning the session's folder plus any allowed roots. Sandboxed shell commands keep read access to three kinds of location under it: system locations such as `/usr`; the session's plugin and attachment folders, which become read-only; and the user's git configuration files, namely `~/.gitconfig` and the `config`, `ignore`, and `attributes` files under `~/.config/git`. Those git files can hold credentials of their own, such as tokens in remote URLs.